**Can Claude Tag SSH into a server if I allow the domain?**

*I'd like Claude to SSH into our build box from a Slack channel. I figured I'd add the hostname as a domain entry in the bundle. Will that do it?*

No. Domain entries control what passes through Agent Proxy, the proxy at the network boundary of Claude Tag's sandbox, and that proxy carries HTTP and HTTPS only. SSH isn't HTTP, so it can't cross the proxy, and the same is true of any other non-HTTP protocol. Adding your build box as a domain entry allows HTTP or HTTPS requests to that hostname on the ports and methods you set, but it doesn't make the machine reachable over SSH.